On Monday morning Priya opens the Claude desktop app and sees `Gateway was unreachable`. The message means that at startup the app couldn't reach the base URL configured for her organization's LLM gateway, the proxy between the app and the model provider. She should check the URL and the network path with a one-token curl request, after exporting both variables in her shell:

```bash
curl -sS -w '\n%{http_code}\n' -X POST "$ANTHROPIC_BASE_URL/v1/messages" \
  -H "Authorization: Bearer $ANTHROPIC_AUTH_TOKEN" \
  -H "anthropic-version: 2023-06-01" \
  -H "content-type: application/json" \
  -d '{"model": "claude-sonnet-4-6", "max_tokens": 1, "messages": [{"role": "user", "content": "."}]}'
```

If her gateway expects `x-api-key`, she replaces the `Authorization` header with `x-api-key: $ANTHROPIC_API_KEY`. A response with a `content` field shows that the gateway is reachable and the credential works. An unknown-model error also confirms the URL and credential, while `401` means the credential was rejected.